A `--hold-idle-file` hold keeps an idle session on a Claude Code self-hosted runner (v2.1.311 or later) while the host touches a file, but a changing file doesn't guarantee the hold continues. It can end when `--max-hold-min`, the cap on a hold, runs out; raise the cap to hold longer. It can also end in a forced release, when a limit you set with `--retire-at`, `--defer-shutdown-max-min`, or `--kill-session-after-min` arrives; set a later limit in that case. Self-hosted environments are in public beta on Team and Enterprise plans.